Before deep debugging of a Zoom Meeting SDK Web integration, a developer can run a short set of preflight checks. The partner-built Zoom plugin for Claude, which lives in the anthropics/knowledge-work-plugins repository on GitHub, collects those checks in `RUNBOOK.md`, titled the Meeting SDK Web 5-Minute Preflight Runbook. The file is recommended but not required: the skill is entered through `SKILL.md`, and the runbook sits beside it as an operational convention.